**Check your setup** is the last part of setting up Enterprise Frontier Safeguards (EFS, in beta) on Claude Platform. Send the workspace test requests that contain no sensitive data. After your bucket selection takes effect, new objects appear under `slab/` or `safeguards-data/slab/` in the bucket that you chose under **Sealed Safety Data storage**. That setting controls where Anthropic sends the encrypted prompts, responses and model reasoning called Sealed Safety Data.